# Questions and answers: limits and edge cases in the Claude Messages API browser tools

**How far can one `scroll` call move?**
The optional `scroll_amount` field has a minimum of 1 and a maximum of 10. Its unit is the scroll-wheel notch, not the pixel.

**What happens when `scroll_amount` is left out?**
The default is 3 notches.

**Can a coordinate be negative?**
No. In a `BrowserCoordinateTarget`, the object that names a point in the browser viewport, both `x` and `y` have a minimum of 0. The lowest valid point is the top-left corner:

```json
{ "type": "coordinate", "x": 0, "y": 0 }
```

**What are the coordinates measured against?**
They are viewport pixels. `x` is the distance from the left edge of the viewport and `y` is the distance from the top edge. This is the same frame that a full-viewport screenshot uses.

**How much can `read_page` return?**
The tool's output, a structured accessibility tree containing element references like [ref_7], is capped at 50,000 characters. If a page goes over, narrow the request by setting `ref` to read only the subtree under one element, or by lowering `depth`.

**Does an empty `read_console` result show that nothing happened in a tab?**
Not for a tab that predates the driver's attachment, where an empty result does not mean there was no traffic. The tool reports log entries, errors and warnings gathered since the driver attached to the tab and since the previous read, and it gives one line to each entry.